Anthropic's "A guide to the anatomy of effective commerce agents" notes that commerce domains rarely separate cleanly. Its example is a returns flow, which might need the order history, the current cart and the product catalog. A design that assigns one subagent to each domain then faces two outcomes: it duplicates that access everywhere, or it hands off in the middle of a task.